# Design note: one delete script for Claude user profiles on AWS and Google Cloud

**Goal.** A shell script deletes a Claude user profile on either Claude Platform on AWS or Google Cloud (Anthropic managed), using the Delete User Profile endpoint.

**Input.** The script takes a platform name and a profile ID. The ID becomes the `user_profile_id` path parameter, a string with the `uprof_` prefix, for example `uprof_011CZkZCu8hGbp5mYRQgUmz9`. Callers should already have stopped sending that ID before they run the script.

```bash
PLATFORM=$1
USER_PROFILE_ID=$2

case $PLATFORM in
aws)
  curl https://aws-external-anthropic.$AWS_REGION.api.aws/v1/user_profiles/$USER_PROFILE_ID \
      -X DELETE \
      -H 'anthropic-version: 2026-10-21' \
      --aws-sigv4 "aws:amz:$AWS_REGION:aws-external-anthropic" \
      --user "$AWS_ACCESS_KEY_ID:$AWS_SECRET_ACCESS_KEY" \
      -H "x-amz-security-token: $AWS_SESSION_TOKEN" \
      -H "anthropic-workspace-id: $ANTHROPIC_AWS_WORKSPACE_ID"
  ;;
gcloud)
  curl https://claude.googleapis.com/v1/projects/$ANTHROPIC_GOOGLE_CLOUD_PROJECT/locations/global/claudeOrganization/invoke/v1/user_profiles/$USER_PROFILE_ID \
      -X DELETE \
      -H 'anthropic-version: 2026-10-21' \
      -H "Authorization: Bearer $(gcloud auth application-default print-access-token)"
  ;;
esac
```

**AWS branch.** The request is signed with SigV4, the AWS request signature. The region appears twice, in the host name and in the `--aws-sigv4` value. The access key ID and secret go to `--user`, the session token goes in `x-amz-security-token`, and the workspace ID goes in `anthropic-workspace-id`.

**Google Cloud branch.** Here the path places the project and `locations/global/claudeOrganization/invoke` ahead of `/v1/user_profiles/`. Authentication is a bearer token printed by `gcloud auth application-default print-access-token`.

**Output.** The endpoint returns a `DeletedUserProfile` object. Anything that parses the script's output should take the deleted profile's `uprof_` identifier from `user_profile_id`. An `id` field with an identical value is also present, but it is deprecated in favor of `user_profile_id`.